**Keeping web search working in Claude for Government**

A member who loses web search after **Sign out everywhere** gets it back by relaunching Claude Desktop. A one-time relaunch prompt also went to members with web search on when Claude for Government release 2026.11.03.1 altered the way Claude Desktop and Claude Code reach web search. Network teams have a step too if their firewall or secure web gateway permits web search by URL path. That rule needs the Claude for Government address followed by:

```text
/gateway-api/mcp/web-search
```